`/imessage:configure`, the status skill of the iMessage plugin for Claude Code, tests Full Disk Access by listing the Messages database:

```sh
ls ~/Library/Messages/chat.db
```

If the command fails with "Operation not permitted", access has not been granted. The skill then tells the user to grant Full Disk Access to their terminal, or to their IDE if that is where Claude Code runs, under System Settings → Privacy & Security → Full Disk Access. The iMessage server can't read chat.db without it.